**Q: For forecasting: doesn't frontier-model spend in a two-model Claude system just track total task volume?**

Each strategy has a more specific driver. In an advisor pairing, a smaller model (the executor) runs the loop and the frontier model is consulted for plans and corrections. Frontier cost there scales with how often the executor gets stuck.

In an orchestrator pairing, the frontier model runs the loop: it plans, dispatches pieces of work to other models, and synthesizes what comes back. Frontier cost there scales with how hard the pieces are to coordinate.

So forecast from the matching variable. For an advisor, estimate how frequently your executor needs help. For an orchestrator, look at how much coordination the subtasks demand.